**Q: How is Claude supposed to pick the deposit percentage on a proposal?**

It should take it from your own history. The gotchas file for the proposal-builder skill in Anthropic's Small Business plugin tells Claude to pull deposit terms from past proposals and to flag any softening from your standard, instead of using a reasonable-sounding figure without checking. Deposit terms are cash flow, and a quiet drop from 50% to 25% on a material-heavy job can leave the owner financing the customer's equipment. The file shows how a lower deposit should be flagged:

```
Your usual deposit is 50%. I put 40% here since it's a repeat-adjacent
customer. Change it if you'd rather not.
```